From 10 minutes to 72 hours after a deploy, a Firetiger agent can monitor health and post the issues it detects directly on the pull request. This deployment tracking is done by commenting `@firetiger` on pull requests. Within Claude Code, the Firetiger plugin handles it through the slash command `/firetiger:monitor-deploy`, one of the six commands the plugin provides.